The variants table is the first of two tables on a custom hillclimb results page, an HTML page made alongside `report.html` during an eval hillclimb, the round-by-round improvement of a Claude app against an eval. Each variant, meaning each version of the app that was scored, takes one row. That row holds a one-line description of the change, the held-out score with its interval, the train score, and the guardrail and cost columns carried over from the hillclimb status table. The best variant is marked.